`thinking: {type: "disabled"}` is rejected by Claude Sonnet 5.5: the Claude API returns a 400 for it. Thinking can still be turned off on this model, but through another type and only at effort `high` or below. The request fragment to send is:

```json
{"thinking": {"type": "between_tools"}}
```

This applies to Claude Sonnet 5.5; on Claude Sonnet 5.6, `between_tools` itself returns a 400.